On Monday, Hana noted the revision IDs of a dashboard her sales team keeps republishing. On Friday her script asked for one of them and got "not found," although the dashboard was still in use.

A `404` from the Compliance API's Artifact version download, `GET /v1/compliance/apps/code/artifacts/{artifact_id}/versions/{version_id}`, has several possible causes. The Artifact may not exist, the API key may be unable to read it, or the version may no longer be kept. Hana's case fits the last one: older versions are dropped as new ones are published, so she should list the Artifact's versions again and take a current ID from its `versions` list.

One more cause is easy to miss. The endpoint also returns `404` when the organization's customer-managed encryption key can't be used. In that case the right move is to retry once the key can be used again.